Before promising anything to department heads, a university's collaboration tools lead needs to check one thing. She has heard that Claude can now be configured for a public Slack channel ahead of joining it, and she wants to know which plans get this and who it is meant for.

The Claude changelog entry of Oct 20, 2026, titled "Set up Claude for a public Slack channel before it joins", lists those details. The surface is Slack, the department it addresses is IT and admins, and the account types are Team and Enterprise. The feature is marked beta. If her organization has a Team or Enterprise account, the listing covers it. The setup is done by searching for the public channel in Claude Tag's admin settings, and it applies once someone adds Claude in Slack.